**How long the reference async tool loop survives failed requests**

Usually less than a minute of failing requests is enough to end the reference Python async tool loop for the Claude Messages API, though the period stretches when the API specifies a wait. An error that the SDK doesn't retry ends it as well. On exit, the `finally` block halts any slow tool work in progress, such as a test run. The retry window comes from one client setting: `anthropic.Anthropic(max_retries=10)`, raised from the SDK default of 2.